Update Service Account (`POST /v1/organizations/service_accounts/{service_account_id}`) in the Claude API authenticates with an OAuth access token that carries the `org:admin` scope. The token can come from a workload identity federation rule or from this command:

```bash
ant auth login --scope org:admin
```

Admin API keys are not accepted by this endpoint. Setting `organization_role` to `admin` may additionally require an interactive credential, meaning a user OAuth token or a Console session.